**Which Compliance API endpoint lists the scheduled tasks our people have set up in Cowork? And can I see in the log when somebody edits one?**

No endpoint does that. The Compliance API cannot list an organization's Cowork scheduled tasks, and it cannot list Claude Code cloud scheduled tasks either. The Activity Feed, its log of organization events, has no record of a user creating, editing, or deleting such a task.

For Cowork you can still see the runs. They appear as remote sessions, and the `scheduled_task_id` field names the task whose run started each one. Be aware that deleting a scheduled task also deletes the sessions its runs started. Deleted remote sessions are not recoverable, so export any you want to keep beforehand.